Priya works in sales operations, where people speak in first names, acronyms and account nicknames. Spelling all of it out for an assistant takes longer than sending the message herself. Her question is whether Claude could follow a request phrased the way she would phrase it to a teammate.

The Productivity plugin in the Claude marketplace has a two-tier memory system that teaches Claude the user's shorthand. Its listing illustrates this with one sentence a user might say:

```
ask todd to do the PSR for oracle
```

According to the listing, Claude then knows exactly who, what and which deal is meant. The first name, the acronym and the one-word deal reference are resolved from the shorthand that the memory has taught Claude. For Priya, `/start` initializes that memory, and `/update --comprehensive` suggests new memories after scanning email, calendar and chat.